For local development against the Claude API in Go, keep the key out of the code and let the environment supply credentials. Any one of three things works: `ANTHROPIC_API_KEY`, `ANTHROPIC_AUTH_TOKEN`, or an `ant auth login` profile. The Anthropic Go SDK resolves them when the client constructor, `anthropic.NewClient`, receives an empty argument list:

```go
client := anthropic.NewClient()
```